AirOps polled its own team on Claude's impact after adopting Claude Enterprise and Claude Code across the organization. The consensus was a 2x increase in productivity, and individual savings ranged from 20 to 40 hours per week. One team member reported completing two weeks of work in one week. Another described spending 15 to 20 hours per week in Claude Enterprise alone, plus 40 hours weekly in Claude Code. These figures are self-reported by AirOps employees and appear in Anthropic's case study on the startup.